The pre-launch checklist for Claude Cowork lists four things that an administrator confirms before opening the product to a pilot group:

- One user has completed a real task end-to-end.
- OTEL (OpenTelemetry) dashboards are live and receiving data.
- The plugin marketplace, if applicable, is seeded with at least the Anthropic plugins relevant to the pilot teams.
- A support channel is live, and escalation paths are documented.